Application Default Credentials (ADC) is where the SDK client for Claude Models on Google Cloud (Anthropic managed) gets its Google access token. Any credential source that ADC supports works. For local development, sign in with this command:

```bash
gcloud auth application-default login
```

On Google Cloud, for example on Compute Engine, GKE, or Cloud Run, the client automatically uses the service account attached to the workload.